Honeycomb's connector for Claude, which works with observability data and SLOs in a honeycomb.io account, provides 13 tools. Its Claude marketplace listing names them in this order: `feedback`, `get_dataset`, `get_dataset_columns`, `get_environment`, `get_query_history`, `get_slos`, `get_team_info`, `get_trace`, `get_triggers`, `list_datasets`, `list_environments`, `run_unsaved_query` and `search_columns`. Eight of the names begin with `get_` and two begin with `list_`.